`workflows` is a setting that sits in the `multiagent` block of an agent in Claude Managed Agents (beta). It turns dynamic workflows on or off, meaning it decides whether the agent can write workflows (programs that run many agents and combine their results) and start workflow runs (executions of those programs). The C# and Go SDKs capitalize both names: the setting is `Workflows` and the block is `Multiagent`.